`betaAgentToolset20260401()` (TypeScript) and `agenttoolset.BetaAgentToolset20260401()` (Go) provide the built-in toolset for a Claude Managed Agents (beta) self-hosted worker. When the worker also serves a wrapped Model Context Protocol (MCP) server, it registers the server's converted tools next to that toolset: `mcpTools()` does the conversion in TypeScript and `mcp.NewBetaTools()` does it in Go. All of this runs through `EnvironmentWorker`, which only the Python, TypeScript and Go SDKs include.